**Finding the cheapest Claude setup that still passes an eval**

The goal is the lowest-cost Claude API configuration that keeps meeting a quality bar, such as the 10/10 eval score targeted in the Claude Cookbook's cost optimization guide of August 9, 2026. Its order ran Opus at `high`, `medium` and `low`, then Sonnet at the same three levels, then Haiku 4.5, which accepts no level. The rule behind that order: reduce the level on the current model, and after a pass at `low`, move down one tier and restart at `high`. Those levels are values of `effort`, which scales thinking and tool-use tokens.